**What command triggers a Skill in Claude?**

*I figured I have to tell Claude which Skill to run each time. And how would I know it used one?*

No manual trigger is required. Claude picks a Skill (a folder of instructions, scripts, and resources for a specialized task) automatically, based on what you ask. That holds for Anthropic's built-in Skills and for custom Skills you have saved to your Skills list. For example, "Create an Excel spreadsheet tracking monthly expenses with formulas for totals" invokes a Skill, and so does "Generate a PDF report summarizing this data." To confirm that one was used, look at Claude's chain of thought while it works, where the Skill is mentioned.